`files-api-2025-04-14` is the beta header that older code sent when calling the Claude Files API, the feature for uploading files and referencing them in messages. The Files API is now out of beta. Current code written with the Anthropic Java SDK should move off this header and call `client.files()` with no beta header, which requires SDK 2.56.0 or later.